A newly promoted analyst planned to start her first coverage report by drafting the front page, reasoning that it comes first. The usage notes of the initiating-coverage report template, in Anthropic's `anthropics/financial-services` repository, advise the opposite order. They call page 1 the most important page and require it to hold all key information: fast facts, a financial snapshot, three charts, a valuation summary, the thesis and the risks. Although this executive summary appears at the front, the notes say to write it last, after completing the full analysis. She therefore finished the company, growth, financial, industry and valuation work, and only then assembled page 1 from those results, checking that each of the six required items was present.